**Q: Without a prior-art search, what can ip-legal's invention screen really catch?**

It catches the clear cases at either end. The `invention-intake` skill in Anthropic's claude-for-legal repository looks for obvious disqualifiers: the invention is already on the market, it was publicly disclosed two years ago, or it is plainly an abstract idea. It also looks for obvious go-aheads: a new mechanism, a technical advance, recent conception, or secret use. Everything that falls between those two groups needs a prior-art search and a registered practitioner's review. Even an obvious go-ahead is reported only as passing the initial screen and warranting investigation, never as patentable.